The `analyze_citeseq` function in the scvi-tools skill's totalVI reference, part of Anthropic's Bio-Research plugin, moves to modeling once CITE-seq quality control is done. It copies counts to `layers["counts"]`, subsets to highly variable genes with `flavor="seurat_v3"`, sets up the data and trains totalVI. Afterwards it saves the latent space in `obsm["X_totalVI"]`, stores normalized RNA and denoised protein, then runs neighbors on `X_totalVI`, UMAP and Leiden clustering.

```python
scvi.model.TOTALVI.setup_anndata(
    adata,
    layer="counts",
    protein_expression_obsm_key="protein_expression",
    batch_key=batch_key
)
model = scvi.model.TOTALVI(adata, n_latent=n_latent)
model.train(max_epochs=200, early_stopping=True)
```